**Two language servers enabled in Claude Code, both set up for the same file type. Do I get diagnostics from both?**

You get one. Claude Code assigns a single LSP (language) server to each file extension. When two enabled servers claim the same extension, the one registered first handles those files, and the second isn't used for them. It makes no difference whether both servers come from one plugin or from two separate plugins.

Claude Code reports the conflict as a warning on the **Errors** tab in `/plugin`:

```text
LSP server "<name>" is not used for <ext> files
```

The name in the message identifies the server that lost out, and `<ext>` is the contested extension, such as `.go`.